**A missing GitHub connection doesn't block creating a scheduled task**

You can still create a cloud scheduled task in Claude Code while your Claude account lacks a working GitHub connection. Claude Code mentions the gap in a setup note, which identifies the repository and carries the wording "GitHub isn't connected to your Claude account", and creation goes ahead. To connect, run `/web-setup` or go to https://claude.ai/connect-github. The command that treats the message as a non-blocking note in this way is `/schedule`.